**I'm new to this and want Claude to sort my search results by how well they answer a question. What do I actually need to put in the prompt?**

What you are describing is a re-ranking prompt, and its structure is simple. Give Claude two inputs: the user's question, and all the candidate documents that your search returned, each labeled with an id. Then give it one task: select the k most relevant documents for answering the question, where k is the number of results you want back, and list them in order of decreasing relevance. If a user asks about an incident and you set k to 3, Claude receives the question and every candidate, then names the three best matches with the strongest first.